A nonprofit's data volunteer has a Python job that writes a lengthy gardening almanac for members, and it keeps stopping at the output limit. She wants the smallest possible change that gets the whole text.

Resumable Messages, in beta on the Claude API, lets a paused turn continue in later requests, and the Python SDK automates it with `BetaAutoResumeMiddleware`:

```python
from anthropic import Anthropic, BetaAutoResumeMiddleware

client = Anthropic(middleware=[BetaAutoResumeMiddleware(max_resumes=3)])

with client.beta.messages.stream(
    model="claude-opus-5-6",
    max_tokens=32768,
    messages=[{"role": "user", "content": "Write a 20,000-word gardening almanac."}],
) as stream:
    response = stream.get_final_message()

print(response.stop_details)
```

`max_resumes=3` limits each turn to three resuming requests. Because the call goes through `client.beta.messages`, the SDK enables the feature and sends the beta header itself. Every request is billed, and `response.stop_details` deserves a look because the result can be unfinished.